Hannah is staring at her agent definition, hunting for the field where a customer's GitHub token should go. She is starting to think she needs a separate agent for every customer.

She needs neither. In Claude Managed Agents the agent definition just lists the MCP (Model Context Protocol) server as usual, and credentials are wired in when a session is created. The token sits in a vault, a per-user credential container, and the session refers to it through `vault_ids`. In the Python SDK, with `client`, `env`, `agent` and `vault` already created:

```python
session = client.beta.sessions.create(
    environment_id=env.id,
    agent={"type": "agent", "id": agent.id, "version": agent.version},
    vault_ids=[vault.id],
    title="Operate demo",
)
```

On every tool call, the API looks up the credential with the matching MCP server URL. The agent never sees the token itself, and Hannah does not pass it on the request.